**Q: New to Claude Desktop. The Code tab has a card saying "Sign in again to continue" and I'm not sure what to press.**

Click **Sign in again** on the card, then complete the sign-in. The Claude Desktop app shows this card when a local, WSL, or SSH session in the Code tab needs a new saved sign-in and you haven't signed in recently.

You may also see a banner at the top of the Code tab whose text starts with `Sign in again to use Claude Code`. In that case, click the **Sign in again** button on the banner. For these session types, a prompt up to about once a month per account and organization on each computer is routine.